**Q: I found a file called `learning-commons-kg.md` in Anthropic's k12-teacher-skills repo. What is it for, and does it get read every time a lesson is differentiated?**

It isn't read every time. The file belongs to `k12-lesson-differentiation`, a skill in the GitHub repository anthropics/k12-teacher-skills that adapts an existing lesson into below, at and above proficiency-level tiers. It lists, subject by subject, the sequence of calls to make to the Learning Commons Knowledge Graph, whose Claude connector gives access to academic standards across all 50 states and the progressions beneath them.

Step 2 of the skill uses the file only when that connector is available. If the connector isn't connected, the file is skipped entirely and the fallback written in Step 2 of the skill's SKILL.md applies.